A manager at a recycling company asks for a one-line status: does the sorting-line report assistant have the extra safeguards available, or is paperwork still pending? The developer was about to dig through old email threads.

The button labels answer it faster. For Enterprise Frontier Safeguards (EFS), in beta on Claude Platform, three labels mark three states:

- **Configure**, shown with **Enterprise Frontier Safeguards** on the Claude Console Programs page (https://platform.claude.com/settings/programs), means the organization has access.
- **Apply**, on the **Enterprise Frontier Safeguards** card in the Verification Portal (https://portal.anthropic.com), means the company needs to apply.
- **View**, on that same portal card, means the company already applied and is waiting for the decision.

If the developer can't sign in to the portal, or nothing explains why access is missing, the Anthropic account team or Anthropic support is the contact.